# SSO changes in the Compliance API activity feed

The Claude Compliance API lists a tenant's compliance activities at `GET /v1/compliance/activities`. Several activity types concern single sign-on (SSO), and three of them are easy to confuse because their names and fields overlap.

`org_sso_toggled` covers SSO itself. It is recorded when an organization's SSO is toggled on or off, and its boolean `enabled` field states whether SSO login is enforced once the change has been made.

`org_sso_seat_tier_assignment_toggled` covers a different switch, SSO seat tier assignment. Here `enabled` reports whether seat tier assignment is on after the change. A second field, `previous_enabled`, reports whether it was on before. That second field is optional and can be null, so a consumer cannot count on always having a before value.

`org_sso_seat_tier_mappings_updated` covers the mappings, each of which links an identity provider group to a seat tier. Two arrays describe the update: `current_mappings` holds the mappings after the change, and `previous_mappings` holds the mappings before it. Both are optional and nullable.

An entry in `current_mappings` has two fields. `idp_group_name` is a string with the name of the identity provider group. `seat_tier` is an optional string naming the tier that members of the group receive, and it is null when the mapping assigns no seat.

Because both toggle activities have a field called `enabled`, the `type` must be read first. A value of `true` means enforced SSO login on `org_sso_toggled`, and it means active seat tier assignment on `org_sso_seat_tier_assignment_toggled`.